**Turning a plugin ID into a readable name with Python**

A log line may carry only an identifier such as `plugin_01Hq3vX8kZcN2mB7pR4tY9wL`. To learn which Claude Enterprise plugin it refers to, there is no need to list the whole inventory: a key holding `read:plugins` can look up that one plugin and read its `name` and `id`.

```python
import anthropic

client = anthropic.Anthropic()
plugin = client.organization.plugins.retrieve("plugin_01Hq3vX8kZcN2mB7pR4tY9wL")
print(f"{plugin.name} ({plugin.id})")
```

The call shown is the Python SDK's `client.organization.plugins.retrieve`, which sends the Plugins API request `GET /v1/organizations/plugins/{plugin_id}`.